When an embedded Zoom meeting in a React Native app needs a preflight check or debugging, a 5-minute checklist is available in a file called `RUNBOOK.md`. Separate troubleshooting documents deal with common issues, version drift, and deprecated items and contradictions. All of these come with `zoom-meeting-sdk-react-native`, a skill of the partner-built Zoom plugin for Claude, which is kept in Anthropic's GitHub repository anthropics/knowledge-work-plugins.